The second install has passed its tool call test, yet the first install's certificate authority (CA) is still in use on the MCP tunnel in Claude Enterprise. In a certificate option change, added Docker Compose hosts can be the reason, since setting up the new install doesn't switch them. Each one is removed and then added from the second install, which becomes the first host, under that host's own name and directory. Moving the added hosts this way comes ahead of removing the first install.